The chief financial officer of a manufacturer sent his advisers three bullet points for a deck: the plan will "make more money", "cut costs" and "help with" the integration. The adviser editing the slide has to lift these to investment banking (IB) standard.

She can take the wording from the IB Terminology Reference, kept in the ib-check-deck skill of the pitch-agent plugin in Anthropic's anthropics/financial-services repository. In its replacement table, "make more money" turns into "enhance profitability" or "drive margin expansion". "Cut costs" turns into "implement cost optimization" or "drive operational efficiencies". The general-purpose "help with" is replaced by "support" or "facilitate". The edited bullets might say that the plan will enhance profitability, drive operational efficiencies and support the integration.